`terraform taint` and `terraform apply -replace=...` must not be run on a grant created by `customer-bucket-setup-gcs.tf`, the Terraform file for Google Cloud customer-owned storage in Enterprise Frontier Safeguards (beta). The file's `prevent_destroy` setting must stay as well. The Cloud KMS key that encrypts the bucket has its own limits: don't change the bucket's default key, and don't disable or destroy the key or its versions or remove its grant to Cloud Storage, since objects would become unreadable.